Every example the developer of a telescope-scheduling assistant finds for connecting workloads to the Claude API shows SPIRE settings, but the observatory uses a different product that conforms to SPIFFE, the workload identity standard. The settings don't map to anything in its admin screens.

Only part of Workload Identity Federation (WIF) setup is SPIRE-specific. With another SPIFFE issuer, two jobs follow that product's own documentation: configuring its OIDC discovery endpoint and arranging retrieval of JWT-SVIDs, the signed tokens that carry a workload's SPIFFE ID.

One condition applies before moving on. The tokens must include `iss` and `iat`, which Anthropic requires although the JWT-SVID spec doesn't mandate them. After both are populated, the remaining work is the same for any SPIFFE implementation: configuring Anthropic, acquiring and using the token, and scoping the federation rule.